A pest-control scheduling company keeps a state machine for Access Transparency events, and it jumps straight to "confirmed in the log" whenever an event shows a position number. The developer wonders whether a step is missing.

One is. `transparency_log_leaf_index`, served on Activity Feed events, is a pointer into the transparency log (beta, Compliance API) and does not prove anything by itself. Before treating the event as committed, fetch and verify an inclusion proof with `GET /v1/compliance/transparency_log/inclusion?leaf_index={index}`.

For an index read from a served event, a `404` is transient: the latest checkpoint, the log's signed statement of its entries, does not cover that position yet, so retry after a short delay. The anomaly to escalate is a present index whose inclusion proof still cannot be fetched long after a covering checkpoint should have been published.